Claude Desktop, Anthropic's desktop app for Claude, can be deployed on two operating systems: Windows and macOS. Each platform has its own deployment guide in the Claude Help Center. The Windows guide is titled "Deploy Claude Desktop for Windows," and the macOS guide is titled "Deploy Claude Desktop for macOS." Both are listed under General in the Help Center's Claude Desktop collection, alongside a separate article on installing the app.